The portfolio-rebalance-review skill, in Anthropic's Claude for Financial Advisors plugin, uses a meeting-intelligence tool such as Zocks when one is connected. Claude pulls the tool's AI results and insights for the household and checks potential changes against the client's stated risk tolerance, life events and the IPS (investment policy statement) on file. A mismatch is flagged inline against the specific change it bears on, not as a general blurb at the top. The skill treats the tool as a sentiment and context source, never a portfolio book of record.